**Q: I connected a GitHub MCP server to my Claude agent and most tasks use almost none of its tools. Anything built for this?**

Tool search on the Claude Platform is meant for requests that carry many tool definitions. It lets you defer definitions so they aren't all sent as input up front. Anthropic measured your case directly: deferring a GitHub MCP server's toolset saved 20%. With 500 tool definitions attached, the saving reached 45%. Latency was neutral. For tools the task never needs there is no quality cost, and measured accuracy with tool search fell in the same range as accuracy without it.